# Worked example: computing an MCP SDK's tier under SEP-1730

SEP-1730, "SDKs Tiering System", is a Model Context Protocol (MCP) proposal created on 2025-10-29. It has Final status and is kept as a historical record, so the current MCP specification and its changelog are authoritative for requirements today.

The proposal's requirements matrix derived an SDK's tier from three inputs: protocol feature support as measured by conformance tests, GitHub support stats, and documentation quality as reported by the SDK itself. Its example covered three SDKs:

| SDK | Conformance tests | GitHub support stats | Documentation | Computed tier |
| - | - | - | - | - |
| A | 85% | 10 days | Good | Tier 2 |
| B | 60% | 100 days | Minimal | Tier 3 |
| C | 100% | 5 days | Good | Tier 1 |

SDK C met the 100% compliance that Tier 1 required. SDK A cleared the 80% threshold for Tier 2 but fell short of full compliance. At 60%, SDK B landed in Tier 3, which had no minimum score.

Each result matches a purpose that the proposal gave for having three tiers. Tier 1 ensures that users have a well supported, fully featured SDK. Tier 2 gives an improving SDK, such as A, a clear pathway. Tier 3 lets people experiment without creating a barrier to entry.

Security obligations also followed the tier. As a Tier 1 SDK, C would have to address security issues within 7 days. A and B, like SDKs in every tier, were encouraged to follow security best practices. The conformance tests themselves included security validation.